**Worked Example: Turning Four Requested Lifetimes into `expiresInSeconds`**

Four teams share a Java service that uploads PDFs to the Claude Files API, and each asks for a different file lifetime. The Java SDK expresses a lifetime through `expiresInSeconds` on `FileUploadParams`. The value is a whole number of seconds, counted from the upload, and the allowed range runs from 3,600 (1 hour) to 7,776,000 (90 days).

| Request | Seconds | Within range? |
|---|---|---|
| 30 minutes | 1,800 | No, below 3,600 |
| 6 hours | 21,600 | Yes |
| 7 days | 604,800 | Yes |
| 120 days | 10,368,000 | No, above 7,776,000 |

The first team has to accept at least an hour. The fourth has to settle for 90 days at most or upload with no expiry. The six-hour request becomes a `long` literal on the builder, using Java SDK 2.56.0 or later and no beta header (`client` is the SDK client):

```java
import com.anthropic.models.files.FileMetadata;
import com.anthropic.models.files.FileUploadParams;
import java.nio.file.Paths;

FileMetadata handout = client.files().upload(
    FileUploadParams.builder()
        .file(Paths.get("/path/to/handout.pdf"))
        .expiresInSeconds(21600L)
        .build());
```

Suppose the upload happens at 09:00. The file then expires at 15:00. A message sent at 15:30 that references it fails, and nobody can rescue it at 14:00 by extending the lifetime, since the expiry can't be changed after upload. A team whose work might run late should therefore choose the larger number at upload time.

One limit applies to all four teams: expiry isn't a guaranteed-deletion control. Anyone who intends to rely on it for data handling should first read File expiration in Anthropic's Files documentation.